**Network isolation in MCP programmatic tool calling**

Network isolation is a security consideration for Model Context Protocol (MCP) programmatic tool calling, also called code mode, in which a model writes code that runs in a sandbox and calls MCP tools. The sandbox should have no direct network access. All external communication flows through the host broker, the part of the MCP host that relays the script's function calls to servers, and the broker enforces authorization and access control on that traffic.